**Say our Confluence is connected but throws permission errors. I figure that kills the whole Brand Voice discovery run?**

It doesn't. The discover-brand skill in Tribe AI's Brand Voice plugin for Claude Cowork has a specific rule for this: if a platform is connected but returns permission errors, Claude is told to note the gap and continue with the other platforms. In your example, Confluence would be recorded as a gap while the search for brand materials carries on across whatever else is connected, such as Google Drive or Notion. The blocked platform is meant to be acknowledged, not silently skipped, and discovery is not halted because of it.